Halfway through wiring a Claude agent into a concert-ticketing service, a Rust developer can write the method calls but keeps guessing at the `use` lines for the parameter structs.

For Claude Managed Agents (beta), the Rust SDK, the `anthropic` crate, follows one rule: a type lives in the module of the resource it belongs to. The call therefore points to the import path.

- `client.beta().agents()` uses types from `anthropic::types::beta::agents`.
- `client.beta().environments()` uses types from `anthropic::types::beta::environments`.
- `client.beta().vaults()` uses types from `anthropic::types::beta::vaults`.

The ticketing service creates an agent and an environment, so its imports begin like this:

```rust
use anthropic::types::beta::agents::AgentCreateParams;
use anthropic::types::beta::environments::{BetaCloudConfigParams, EnvironmentCreateParams};
```

The rule gives the module but not the exact type name. For a binding the developer hasn't seen yet, such as a vault type, the name should be looked up in the crate's `api.md` and source code rather than guessed.